After switching a Rust drone-inspection report writer from worldwide routing to US routing, its author assumes an extra header line on the client is no longer needed and reaches for the delete key.

That line has to stay. The requirement follows the model number and has nothing to do with the prefix. Claude models numbered 4.6 or lower don't support API version `2026-10-21` on Amazon Bedrock's `bedrock-runtime` endpoint, and requests that send it can return a 400 error. The latest SDK sends that version by default. With the Anthropic Rust SDK, the client for such a model is built with the earlier version, `bedrock-2023-05-31`, as a default header:

```rust
let client = bedrock::ClientBuilder::from_env()
    .region("us-west-2")
    .default_header("anthropic-version", "bedrock-2023-05-31")
    .build()?;
```

This same client setup is needed for Claude Opus 4.6 under either ID, `global.anthropic.claude-opus-4-6-v1` or `us.anthropic.claude-opus-4-6-v1`.